A developer testing a research agent wonders about one input in particular: a long company presentation from an outside source. Which part of the system opens it, what can that part do, and what gets passed along afterward?

In the `market-researcher` managed-agent template in Anthropic's GitHub repository anthropics/financial-services, that part is `sector-reader`. The template regards third-party reports and issuer materials as untrusted, and of its three tiers, `sector-reader` is the only one that touches them.

Its reach is narrow. It has the `Read` and `Grep` tools only, so it lacks `Write` and `Edit`. It has no connectors, so it has no link to CapIQ or FactSet. What it returns is length-capped, schema-validated JSON: output limited in size and checked against a defined structure. The other tiers, `comps-spreader` with the orchestrator and `note-writer`, do not touch the untrusted documents.